**A checklist you no longer paste**

Every Friday, Lucía pastes a twelve-step checklist into Claude Code so that it drafts her app's release notes the way she likes. A skill is the proper home for that checklist.

In Claude Code, a skill is a `SKILL.md` file containing instructions, knowledge, or a workflow that Claude adds to its toolkit. Lucía saves her steps here:

```
.claude/skills/release-notes/SKILL.md
```

The skill can come into play in two ways. Claude loads it automatically when it is relevant, or Lucía invokes it directly in the `/skill-name` form, which for her is `/release-notes`.

Skills follow the Agent Skills open standard. Claude Code extends that standard with invocation control and with subagent execution, a subagent being a specialized assistant that runs in its own context window.